**Account deletion and Claude usage credits**

Deleting a Claude account forfeits any usage credits left on it, and Anthropic doesn't refund them. Usage credits are the funds that Pro, Max, and Ultra subscribers buy to continue past their plan's included limits, so use the balance before deleting. Other account changes are treated differently: credits bought directly from Anthropic are refunded on an in-place upgrade to Team, a move to an organization, a closure with Start fresh, or a closure at a domain claim deadline.